**Why MCP has no special message for carrying tool state**

A developer reading Model Context Protocol (MCP) traffic from a shopping cart server would see a string such as `bsk_a1b2c3` come back in one tool result and then show up among the arguments of later tool calls. Nothing at the protocol level marks that string as special, since MCP version 2026-07-28 treats it like any other result text or argument. Tool designers call such a value a state handle, and the advice the specification offers on designing one is non-normative.